**Auditing and cleaning up Claude Platform workspaces**

*Inherited a Claude Platform organization with a pile of workspaces nobody recognizes. I'd like to enumerate them in a script, see who belongs to what, and shelve the dead ones. Does the API reach that far?*

It does. Claude Platform has API operations for listing workspaces, which gives your script the inventory, and for archiving them, which is the operation for the ones you want to retire. Each workspace's members can be managed through the API too, and there is a create operation for when you need a new workspace. All of these are described at `https://platform.claude.com/docs/en/manage-claude/workspaces.md`, so read that page before you write the cleanup script.